`anthropic-version` is a request header that the Claude API's Get Workspace Member endpoint accepts. Its type is string and it is optional on this endpoint. Anthropic's example request for retrieving a user's Workspace membership does include it, with the value `2026-10-21`:

```bash
curl https://api.anthropic.com/v1/organizations/workspaces/$WORKSPACE_ID/members/$USER_ID \
    -H 'anthropic-version: 2026-10-21' \
    -H "Authorization: Bearer $ANTHROPIC_API_KEY"
```